To stop workflows from setting each other off in an endless loop, GitHub does not let the `github-actions` user trigger further GitHub Actions workflows. A side effect shows up when a workflow tags @claude on an issue or pull request using the `GITHUB_TOKEN` generated for that run: nothing responds. Swapping that token for a Personal Access Token (PAT), which GitHub treats like a regular user, or for your own separate app token makes the mention work. The FAQ of the Claude Code GitHub Action, in the anthropics/claude-code-action repository, gives this as the fix.